# Code review: adding a PR Steward skill file

A teammate proposes `.claude/skills/steward/SKILL.md`, the file that sets how PR Steward (the agent that works on GitHub pull requests) behaves for everyone in the repository once it's merged to the default branch.

```markdown
---
name: steward
description: House rules for PR Steward in this repository
user-invocable: false
disable-model-invocation: true
---

- Work on failing checks, merge conflicts, and Important findings from Code Review.
- Leave comments from human reviewers to the author.
- Regenerate `package-lock.json` with `npm install`. Don't edit it directly.
- The `e2e-nightly` check is flaky. Re-run it once before you look for a cause.
```

**On the rules.** Two bullets define scope: what PR Steward takes on and what it leaves to the author. The other two give concrete handling for `package-lock.json` and for the `e2e-nightly` check.

**On overlap.** Please compare these rules with our existing instruction files. PR Steward also reads files such as `CLAUDE.md`, `.claude/CLAUDE.md`, `.claude/rules/`, and the root `AGENTS.md`, taking them from the default branch.

**On who else reads it.** Claude Code's `/ship` and `/steward` commands read this same file. During a watch, Claude follows the copy in the developer's checkout.

**On the test plan.** The description says to test on this pull request, but the test belongs after the merge. Open a test pull request once the file is on the default branch, and comment `@claude steward` if the `claude-pr-steward-watching` label doesn't show up by itself. With the label on, ask a teammate for a review comment. Given the second bullet, the expected result is that PR Steward pushes no fix for that comment.